**Q: I'm new to the Claude Compliance API and just want to try one request from my terminal. What would a curl command look like for getting info about an uploaded chat file?**

Set two shell variables first: `CLAUDE_FILE_ID` with the file's tagged ID (it looks like `claude_file_abc123`) and `ANTHROPIC_COMPLIANCE_API_KEY` with your key. Then run:

```bash
curl https://api.anthropic.com/v1/compliance/apps/chats/files/$CLAUDE_FILE_ID \
    -H 'anthropic-version: 2026-10-21' \
    -H "Authorization: Bearer $ANTHROPIC_COMPLIANCE_API_KEY"
```

This calls the Get file metadata endpoint with a GET request. The file ID goes in the URL path, the version goes in the `anthropic-version` header, and the key is sent as a bearer token. A 200 response is JSON metadata with fields such as `filename`, `mime_type` and `size_bytes`. It does not contain the file's bytes, which come from the sibling `/content` endpoint.